**How invalid thinking that reached Claude is reported**

On a model such as Claude Opus 5.5 or Claude Haiku 5.5, when a request leaves `prefix_mismatch_behavior` unset, thinking blocks can fail the prefix check (because `system`, `tools`, or earlier messages changed) and go to the model with no error. The Claude API reports them one entry per block, so three such blocks produce three entries. The entries appear in the response's `input_transformations` array when the beta header `thinking-binding-controls-2026-08-01` is sent. A single entry has a `type`, a `path`, and a `reason`:

```json
{"type": "thinking_mismatch_allowed", "path": "messages.1.content.0", "reason": "prefix_binding_mismatch"}
```

The type to look for is `thinking_mismatch_allowed`.